Jonas wrote one rule in a release skill's header that does two jobs: it approves tagging commands and blocks force pushes. He plans to move the whole thing into his plugin's `hooks` directory, because with Claude Desktop 19.9903.1 or later, in **Auto mode**, a hook under the `hooks` key of a skill's, slash command's, or sub-agent's frontmatter doesn't approve tool calls.

Moving all of it would weaken the block. Some SSH remote sessions run a plugin without its `hooks` directory, for example when the device gets its configuration from the Enterprise Admin Console. A deny rule placed in that directory would be missing from those sessions.

When a header hook also denies or asks, Jonas should split it and move only the part that approves. The denying or asking part stays in the header, where it still works in Auto mode.